Two departments at a hotel chain added opposite instructions to the same dispatcher prompt, and nobody remembers who maintains the loyalty agent. The engineer running the cleanup cannot settle either matter alone and needs somewhere to put them.

The plan written during the audit step of Anthropic's single-agent-loop-kit has a section for this, "Open questions for owners", in `single-loop/PLAN.md`. It collects three kinds of item: conflicting rules, unclear ownership, and tools that could return less.

The third kind affects verdicts. A subagent can earn its own context by reading far more than the main agent needs afterwards. If its tool could filter, search or paginate instead, the better plan is often `fold` (making it a skill or tools in the main agent) with a better tool, and Claude puts that to the owner as an open question. The audit's check-in reports how many owner-only questions are open.